"AI Fluency for pK-12 Train the Trainer" is a course offered on Claude Academy, the site at academy.claude.com. It is listed under the Academy's Courses and is divided into four lessons. Each lesson page shows where a learner stands in that sequence with a label such as "Lesson 3 of 4" next to the course title.